# Decision guide: what to change after a Claude for Government Analytics API error

The Analytics API (beta) returns errors as JSON. The `error` object has a `message` and may add a `code` and a `request_id`, which you can give your Anthropic representative. The message or code tells you what to change.

**Change the key.** For 401 `invalid or revoked admin API key`, check the key or create a new one; deactivating an organization revokes its keys. For 403 `missing_scope` naming `read:analytics`, use a key created with **Usage and cost reports** on the organization's **Admin API keys** page.

**Change the address.** A 403 or 404 with `missing_scope` for `read:compliance_activities` or `no such Compliance API endpoint` shows that the request hit the Compliance API's address. A new key won't help; send it to the Analytics API's address. For 404 `no such Analytics API endpoint`, end the path in `/usage` or `/cost`.

**Change a header.** For 401 `x-api-key header is required`, send the key in `x-api-key`, setting it yourself if your client or SDK sends only `Authorization: Bearer`, which isn't read. For 400 `beta_header_required`, add `anthropic-beta`.

**Change a setting.** For 400 `The analytics API is not enabled for this organization.`, turn on **Analytics API**.

**Change a parameter.** For 400 `Extra inputs are not permitted`, check the name and its `[]`. For 400 `must be an RFC 3339 timestamp with a UTC offset`, follow `2026-10-01T00:00:00Z`, and write an offset's `+` as `%2B` in URLs you build yourself.

**Change the size.**

| Error | Fix |
| - | - |
| 400 `query_too_large` | Shorten the range. |
| 504 `query_timeout` | Shorten the range or group by fewer fields. |
| 414 (URL over 8 KiB or more than 256 query parameters) | Split the values across several requests. |